The Zoom Accounts API, as inventoried in the Accounts reference of the Zoom plugin for Claude, has 59 endpoint operations, 46 path templates and 6 tags. Tags are the groups under which the operations are listed, and the counts per tag are:

| Tag | Operations |
|---|---|
| Accounts | 11 |
| Dashboards | 26 |
| Data Requests | 5 |
| Information Barriers | 5 |
| Roles | 8 |
| Survey Management | 4 |